Error messages stay on the user's machine. A tool call that errored, or a model call that ended a turn, is classified locally into one fixed code (rate limit, timed out, file not found, python missing, blocked by a permission rule and so on), and that code alone goes out, no more than once per kind in a session. Script errors inside the plugin contribute just the error kind and line number. This is the failure telemetry of Code Modernization for Claude Code; the tool and model failure codes are sent only where that plugin is in use or named in the failing command.